Two branches of an auto-parts distributor use Claude on different clouds, one through Microsoft Foundry and one through Amazon Bedrock. Their shared tooling image has an old build of the Anthropic CLI, `ant`, and the maintainer must decide which release to ship and what each branch should set.

Each platform step in the CLI's credential order has a minimum version and its own triggers:

| Platform | Minimum `ant` | Selected by |
|---|---|---|
| Microsoft Foundry | 2.6.0 | `ANTHROPIC_FOUNDRY_API_KEY`, `ANTHROPIC_FOUNDRY_AUTH_TOKEN` or `--foundry-resource` |
| Amazon Bedrock | 2.15.0 | `ANTHROPIC_BEDROCK_REGION` or `--bedrock-region` |

A release of 2.15.0 or later serves both branches. The Foundry branch should know that `ANTHROPIC_FOUNDRY_RESOURCE` alone doesn't select Foundry. Because the first match wins and Foundry is checked before Bedrock, the image shouldn't export Foundry credentials for Bedrock users. An `ANTHROPIC_API_KEY` in the environment would outrank both platforms.